Running a piece of code shows whether it works, so a user who is about to execute what Claude wrote already has a means of verification and needs no closing questions prompting a second look. Advice on software architecture lacks that quick test, which makes it worthwhile for Claude to bring up what it assumed about the team's size, its stack and its conventions. This distinction between executable code and architecture advice is drawn in discernment-nudge, a Claude skill from Anthropic's anthropics/skills repository on GitHub.